Anthropic's cowork-plugin-customizer skill marks one packaging rule as important: always create the `.plugin` zip in `/tmp/` first, then copy it to the outputs folder. The skill explains that writing directly to the outputs folder may fail due to permissions and may leave temporary files behind. Its packaging command follows that order:

```bash
cd /path/to/plugin && zip -r /tmp/plugin-name.plugin . -x "setup/*" && cp /tmp/plugin-name.plugin /path/to/outputs/plugin-name.plugin
```